**Q: Why does the regulatory-legal setup want my internal policies? I thought it only watched regulators.**

Watching regulators is only part of what the plugin does. Part 3 of `/regulatory-legal:cold-start-interview`, a skill in the regulatory-legal plugin of Anthropic's claude-for-legal repository, spends 2-3 minutes indexing your policy library. Every incoming regulatory change is then diffed, meaning compared, against that library to find which of your policies it touches and who owns them. The index feeds two skills, `/regulatory-legal:policy-diff` and `/regulatory-legal:gaps`. In the interview Claude explains it this way: "Point me at your policy folder. I'll index what's there so when a reg changes, I can tell you which of your policies it touches."